Noor is building a small agent that tidies configuration files. It should run shell commands, read files and edit them, and have nothing else. She has been listing every unwanted tool in `disallowedTools` and worries about missing one.

The `tools` option, added in version 0.1.57 of the Claude Agent SDK for TypeScript, works the other way around: it specifies the exact set of built-in tools available to the agent. It takes three forms:

```ts
tools: ['Bash', 'Read', 'Edit']                  // strict allowlist
tools: []                                        // disable all built-in tools
tools: { type: 'preset', preset: 'claude_code' } // all default tools
```

The first form is the one Noor wants. Leaving `tools` out preserves the earlier behavior, in which all built-in tools are available and can be filtered with `disallowedTools`.